An on-call engineer at a delivery company gets a report that the routing assistant "did something odd" overnight. The logs contain only the final sentence shown to the dispatcher, so he cannot tell which model replied, why it stopped, or whether it asked for a tool.

The response object of the Claude Messages API in the Anthropic Python SDK carries those details. `response.id` is the message ID, which begins with `msg_`. `response.stop_reason` says why Claude stopped, `response.model` names the model, and `response.content` lists the content blocks. Each `tool_use` block, a tool request, has its own ID beginning with `toolu_`.

```python
print(f"Response ID: {response.id}")
print(f"Stop reason: {response.stop_reason}")
print(f"Model: {response.model}")
print(f"Content blocks: {len(response.content)} blocks")
for block in response.content:
    if block.type == "tool_use":
        print(f"Tool ID: {block.id}")
```

One Claude Cookbook run on Claude Sonnet 5.5 printed `msg_011Cfdj5KspNpopEXyAhbhct`, `tool_use`, `claude-sonnet-5-5`, 3 blocks and `toolu_014FismJG9gGgQfUSw9WVjGs`.